`warn-invariants` and `fail-on-warnings` are two inputs of the `validate-plugins` action in anthropics/claude-plugins-community. The first lists invariant codes, the identifiers of the action's policy rules, that are treated as WARN instead of ERROR, and it defaults to `"I1 I3 I5 I8"`. The second defaults to `false`; when enabled, it treats warnings from step 11 (invariants), step 20 (marketplace schema check) and step 40 (local plugin folders) as failures.